**I'm an org owner in Claude for Government but have no admin rights in Entra. How does Microsoft 365 connector setup break down, and what do I need from our IT team?**

Setup happens in two stages. First, someone with administrator access in Microsoft Entra ID registers an application in your agency's Microsoft tenant. Second, an organization owner or tenant administrator, which can be you, enters that application's details on the **Microsoft 365** card on the Config page.

Ask your Entra administrator for three things:

- The **Application (client) ID** from the application's **Overview** page.
- The **Directory (tenant) ID** from that same page.
- Which Microsoft cloud the tenant is in.

Once you have those, you can complete the Config page form yourself.